Omar added his team's ticketing command to Claude Code's allow list, but Claude Code keeps asking for approval each time the command runs. His entry looks like this:

```
"Bash(atlassian-api:*)"
```

Claude Code permissions work by pattern matching in `.claude/settings.json` or `settings.local.json`, and wildcard syntax can be tricky. A pattern like Omar's should work, but it may need exact command matching, so he can try listing the exact command.

When an allow list isn't respected, he should also check both places where settings live: the global file at `~/.claude/settings.json` and the local settings files. Another approach avoids hand-writing patterns. When Claude Code prompts him, he can choose "Yes, and don't ask again for similar commands" and build up his permissions incrementally.